**On-call agent: four requirements**

An on-call agent, as Anthropic CI engineer Sachin Malhotra describes it in his August 18, 2026 article on Claude Tag, needs four things. Memory lets it remember what's been done. Connections and access let it investigate, understand and act. Schedules tell it when to get back to work. Instructions tell it what to do. Malhotra gave this list as the overview for the agent his team uses on CI incidents.